**Q: Can a hook step in when the model gets switched in Claude Code? I'd like our team's scripts to have a say before someone changes models mid-session.**

Yes. Claude Code 2.1.251, released August 28, 2026, added two hook events for this: `PreModelSwitch` and `PostModelSwitch`. Hooks on these events can block a model switch, confirm it, or annotate it.

That release also gave more information to `SessionStart` hooks that run when a session is resumed. They began receiving the session's staleness and the estimated re-cache cost, so a resume hook has both values to work with. To see whether your installation is at 2.1.251 or later, run:

```
claude --version
```